**Limiting and describing the inputs of a Python MCP tool**

A latitude has to fall between -90 and 90, and a US state code has exactly two characters. A Model Context Protocol (MCP) server built on the Python SDK (2.4.0 or higher) can state rules like these in the function signature, where they enter the input schema and cause invalid calls to be refused before the tool body executes. A short description of each argument goes in the same place. The mechanism is a Pydantic `Field` placed inside `Annotated`, for example `Field(min_length=2, max_length=2, ...)` for the state code.

```python
async def get_forecast(
    latitude: Annotated[float, Field(ge=-90, le=90, description="Latitude of the location")],
    longitude: Annotated[float, Field(ge=-180, le=180, description="Longitude of the location")],
) -> Annotated[CallToolResult, Forecast]:
    ...
```